# `PostModelSwitchHookInput` in the TypeScript Agent SDK

`PostModelSwitchHookInput` is the input type of the `PostModelSwitch` hook in the TypeScript Agent SDK (`@anthropic-ai/claude-agent-sdk`). The hook fires once the session's model has changed. Its fields match those of `PreModelSwitchHookInput`, the input of the hook that fires before a requested switch takes effect. The difference between the two field sets is `source`: the earlier hook allows `"command"`, `"picker"` and `"sdk"`, while `PostModelSwitch` also allows `"auto"` and `"resume"`.

```typescript
type PostModelSwitchHookInput = BaseHookInput & {
  hook_event_name: "PostModelSwitch";
  from_model: string;
  to_model: string;
  requested_model: string | null;
  source: "command" | "picker" | "sdk" | "auto" | "resume";
  context_tokens: number;
  prompt_cache_warm: boolean;
  cache_ttl: "5m" | "1h";
  estimated_cache_write_usd: number;
  pricing: "configured" | "catalog" | "default";
};
```